**`WriteToRepository` permission rule in Claude Code**

`WriteToRepository` is a permission rule for the macOS sandbox, added in Claude Code 2.1.361 on January 6, 2027. It lets Claude Code ask before, or deny, what commands write to five hosts: GitHub, GitLab, Bitbucket, Gitea and Forgejo. The following form of the rule targets public repositories:

```
WriteToRepository(*, visibility:public)
```